Pausing a running agent and handing control back to the user is the job of an interrupt event in Claude Managed Agents on Amazon Bedrock, a beta API. An application sends the interrupt through the Send Events endpoint, POST `/anthropic/v1/sessions/{session_id}/events`. When the response reports the events that were successfully sent, the interrupt shows up in its `data` array under the type `BetaManagedAgentsBedrockUserInterruptEvent`.